`limit` is an optional numeric query parameter of `GET /v1/compliance/apps/sessions/local`, the Claude Compliance API endpoint that lists local sessions. It sets the maximum number of results that a request returns. The default is 100, the smallest allowed value is 1 and the largest is 500. This request asks for the largest permitted number:

```bash
curl "https://api.anthropic.com/v1/compliance/apps/sessions/local?limit=500" \
    -H 'anthropic-version: 2026-10-21' \
    -H "Authorization: Bearer $ANTHROPIC_COMPLIANCE_API_KEY"
```